Fatima, a sales analyst on her company's Team plan, can't get Claude's browser extension working, though it runs fine on a friend's personal account. A colleague has it running but finds that Claude won't open one particular website.

Both symptoms can come from admin settings. On Team and Enterprise plans, the admin controls two things about Claude in Chrome. The first is extension availability, meaning whether the extension is enabled for the organization. The second is site access: the admin can restrict which websites Claude is allowed to access using allowlists (permitted sites) and blocklists (barred sites).

Anyone on these plans who is unable to install or use the extension should contact the organization's admin, which is Fatima's next step. Admins can find the details in the Help Center article Claude in Chrome admin controls.